`BetaSelfHostedWork` is the object returned by Update Work Item, the beta Claude API endpoint `POST /v1/environments/{environment_id}/work/{work_id}`. The object is the work resource: it represents one unit of work in a self-hosted environment. A client that patches a work item's metadata through this endpoint receives the work resource itself as the response, including its `metadata` field.